**Does the Sazabi connector give Claude a separate tool for each job, like one for incidents and one for dashboards?**

It does not. The Sazabi connector for Claude exposes two tools, named `execute` and `search`. A tool here is an operation that the connector makes available for Claude to call. Sazabi is an AI-native observability and security platform, and its Claude marketplace listing describes several uses for the connector, such as asking about logs, looking up open issues and incidents, and exploring projects and dashboards. The tool list nevertheless contains only those two names, with no tool named for incidents or dashboards.